`desktopMcpServersListScope` is a Claude Code setting in the MCP group. It chooses where the managed MCP lists apply to servers added in the desktop app. The key works only in managed settings, meaning the configuration your organization deploys, so it has no place in `~/.claude/settings.json`, `.claude/settings.json` or `.claude/settings.local.json`. It concerns servers that were added through the desktop app specifically.